**Migration note: moving a workload from Managed Agents to the Claude Messages API**

Teams that rebuild a Managed Agents prototype on the Messages API need to add one thing that was previously handled for them: prompt caching, the feature that lets the API resume from a previously processed prompt prefix and so cuts processing time and cost considerably when prompts repeat.

**What changes**

| | Managed Agents | Messages API |
|---|---|---|
| Activation | Always on | Opt-in with `cache_control` |
| Default entry lifetime | 5 minutes | 5 minutes |

In Managed Agents, cache reads and writes appear in the session's usage. In the Messages API, a request takes part in caching only when it includes `cache_control`, and the field has two possible locations.

*Top level of the request.* One field enables automatic caching. The system attaches the breakpoint (the end of the cached prefix) to the last cacheable block and slides it forward as turns accumulate. A chat-style workload with an expanding message history is the natural match.

*Individual content blocks.* Each such placement is an explicit cache breakpoint. Use this form when you want to decide precisely which content gets cached.

**Is the work worth doing?** It is most likely to be when the rebuilt prompts carry many examples, large amounts of context or background material, consistent instructions for a repetitive task, or a long multi-turn exchange.

**Check the pacing.** Each use of cached content renews the 5-minute lifetime without an extra charge for the refresh. If gaps between requests will exceed five minutes, a 1-hour cache duration exists, at additional cost.